A technology director at a regional bank has been asked by business colleagues to get an AI agent running for them. His concern is practical: what has to be in place around the agent, and how other teams moved from a trial to something people use every day.

Anthropic's webinar "Claude for Financial Services: Putting agents to work", available on demand, addresses what it takes to stand up a Claude agent in a financial services environment. It covers access, controls and oversight. It also covers deployment patterns that Anthropic says it has seen get a first agent into daily use fast; that observation is Anthropic's own. Since the session also walks through deploying an agent against common workflows, wired into existing data and tools, he can watch it on claude.com to plan the rollout.